Two blockers stand out when `claude-sonnet-5-5` is replaced by `claude-opus-5-6` in Messages API code. One lies outside the thinking configuration: Claude Opus 5.6 has a data retention requirement to satisfy. The other is a value inside it. The new model runs adaptive thinking, with `thinking` left out or typed `"adaptive"`, and it rejects the `between_tools` type, so that value must be removed from the Claude Sonnet 5.5 requests.